Products and customer needs evolve, and support ticket categories shift along with them. A class may be redefined, or a new one may appear. With an established traditional ML (machine learning) system, each such change takes a lot of labor and a lot of data. A team that expects its categories to move and wants to avoid extensive relabeling of training data has good reason to classify tickets with Claude.